**How is the Claude Academy course on human-agent teams taught? I'd like to see what the transition looks like in practice before I try leading one.**

"Building Effective Human Agent Teams (Beta)" follows a team as it moves from single-player AI to multiplayer AI, that is, from using AI as an assistant for tasks to working as a team of humans and agents. The course describes this as a front row seat to what the shift looks like. Its purpose is to equip you to lead the way on multiplayer AI in your own organization. It is a short Beta course, with 5 lessons that take 45 minutes.